**Q: I run Claude Code with plain `-p` from a script. My understanding is that if sec-default overrules one of my plugins, the notice about it only goes to the debug log. Correct?**

Yes. The sec-default mod, which keeps a person's installed plugins from loosening an organization's permission verdicts on `tool.check`, normally writes its held-verdict notice to both the transcript and the debug log. In a plain `-p` run the notice appears in the debug log alone. The hold itself is unchanged: the tool call is still denied, or asked about, and that outcome carries its own message. To see which verdict stood over which plugin in such a run, read the debug log.